**Q: Can I ignore the warning box in `/ip-legal:takedown --counter` and just get the file?**

No. The takedown skill in Anthropic's claude-for-legal ip-legal plugin instructs Claude in counter mode: "Do not write the final output without explicit engagement." The warning box is the skill's "loud gate", which explains that a DMCA counter-notice is sworn under penalty of perjury and consents to federal court jurisdiction, and which asks you to confirm points such as attorney review. Until you explicitly engage with it, Claude holds back the final counter-notice. The skill lists bypassing the gate among the things it does not do, and the gate runs every time in both `--send` and `--counter` modes.